`stream.try_next()` running out of events, or returning an error, says something about the stream and nothing certain about the agent's turn. In the Rust SDK for Claude Managed Agents (beta), the server-sent events (SSE) stream can end or fail while the turn is still under way. The loop below can therefore exit early in two ways: the `while let` stops, or `?` passes an error up. After either one, open the stream again instead of treating the turn as finished.

```rust
while let Some(event) = stream.try_next().await? {
    // handle the event
}
```